A school scheduling tool must decide, for every action Claude requests, whether to ask the administrator, run local code or leave it alone. The Claude Managed Agents Python reference tool loop (`anthropic` 2.19.0+, Python 3.11+) puts that choice in one function:

```python
def next_step(call):
    state = states.get(call.id, call.evaluated_permission)
    if state == "ask":
        return confirm
    if call.type != "agent.custom_tool_use" or state in ("deny", "closed"):
        return None
    if state == "allow":
        return run
    raise RuntimeError(f"Not running {call.id}: its permission is {state}")
```

`states` holds decisions and closures tracked from session events; without an entry, the call's `evaluated_permission` applies. `confirm` prompts the user, and `ask` triggers it for custom, built-in and MCP calls alike. `run` executes the developer's code, only for allowed `agent.custom_tool_use` calls. Denied and closed calls get nothing. A custom call with any other permission value raises an error and never runs.